`configure-codacy-cloud` is a skill included in the Codacy plugin for Claude Code. It tunes the configuration of an existing Codacy Cloud repository directly on the cloud, and it does so without local analysis. The steps that the plugin's listing names include importing the current config, suggesting higher-signal tools and patterns, and reanalyzing.